# Questions and answers: what Claude Code loads from CLAUDE.md at launch

CLAUDE.md is the file of written guidance that Claude reads when Claude Code starts.

**Is there only one CLAUDE.md?**
No. The file can exist in four locations: managed policy, user, project and local.

**Does Claude pick one location and skip the others?**
It does not. All four load together at launch and stack, with nothing dropped.

**Can a developer opt out of the organization's file?**
The managed policy CLAUDE.md cannot be excluded. It is the org-level file, controlled by the platform team, so org policy is in play at all times.

**Does a rule that always loads also get enforced?**
Loading and enforcement are separate things. A line in CLAUDE.md is a request to Claude. Real enforcement comes from a pre-tool-use hook, which is code that executes before Claude takes an action and has the power to block it. Should Claude try to push to main, for example, a hook written for that rule stops the push.

**How can a long file be divided?**
Use the path-to-file import syntax, writing `@` and then the path of the file to include:

```
@.claude/conventions/code-style.md
@.claude/conventions/testing.md
@.claude/conventions/workflow.md
```

**Do imports reduce how much Claude reads?**
They do not. Each imported file is expanded inline at launch, right where its reference appears, so everything loads up front. Imports are a tool for organizing a long file, and the amount of context is unchanged by them.